**Q: We've been writing help-center content for years, and I figured `/kb-article` in Anthropic's customer-support plugin simply stops once it hands over a draft. True?**

It doesn't stop there. The fourth and last step of the skill's workflow tells Claude to offer next steps after generating the article. There are four offers: checking whether a similar article already exists in your connected knowledge base, adjusting the technical depth for a different audience, drafting a companion article, and creating an internal-only version with additional technical detail. For the companion, the skill's example is a how-to that goes with a troubleshooting guide, worded as "Want me to draft a companion article (e.g., a how-to to go with this troubleshooting guide)?"